# Code Review: A Script That Inspects an External Key on Claude Platform on AWS

The change under review adds this shell command, which fetches a CMEK (customer-managed encryption key) config from Claude Platform on AWS:

```bash
curl https://aws-external-anthropic.$AWS_REGION.api.aws/v1/organizations/external_keys/$EXTERNAL_KEY_ID \
    -H 'anthropic-version: 2026-10-21' \
    --aws-sigv4 "aws:amz:$AWS_REGION:aws-external-anthropic" \
    --user "$AWS_ACCESS_KEY_ID:$AWS_SECRET_ACCESS_KEY" \
    -H "x-amz-security-token: $AWS_SESSION_TOKEN" \
    -H "anthropic-workspace-id: $ANTHROPIC_AWS_WORKSPACE_ID"
```

**Request: approved.** The host is the regional `aws-external-anthropic.$AWS_REGION.api.aws`, and the same region appears in the `--aws-sigv4` string that makes curl sign the call. The access key pair goes in `--user`, while the session token and the workspace ID travel as headers.

**Description: please revise.** The pull request calls the result "the workspace's key". The call returns an `ExternalKey` object, a CMEK external key config that belongs to the caller's organization. Although the request sends `anthropic-workspace-id`, configs are organization-scoped, and workspaces attach to them.

**Parsing: use the nested names.** For an AWS key, the details are inside `provider_config`, as in this example:

```json
{
  "kms_arn": "arn:aws:kms:us-east-1:111122223333:key/abcd1234-5678-90ab-cdef-000011112222",
  "type": "aws",
  "region": "us-east-1",
  "role_arn": "arn:aws:iam::111122223333:role/anthropic-cmek"
}
```

The four keys to read are `type`, `kms_arn`, `region` and `role_arn`.

**Planned follow-up: reconsider.** The author intends to change provider fields later on a config that workspaces already use. Once any workspace references a config, those fields are effectively immutable, since the data already encrypted depends on the config for decryption.